**Q: We run Zoom's full-page Client View and need it on Zoom for Government endpoints. I believe that means two settings, a library path and a web endpoint. Am I reading that properly?**

You are. To point Client View in the Zoom Meeting SDK for Web at Zoom for Government (ZFG), call `ZoomMtg.setZoomJSLib()` with the `source.zoomgov.com` library URL and `'/av'`, then pass `webEndpoint: 'www.zoomgov.com'` to `ZoomMtg.init()`. The Zoom plugin's web reference in Anthropic's knowledge-work-plugins repository lists this as the alternative to the ZFG-specific npm package, and it leaves `{VERSION}` in the URL as a placeholder:

```javascript
ZoomMtg.setZoomJSLib('https://source.zoomgov.com/{VERSION}/lib', '/av');
ZoomMtg.init({
  webEndpoint: 'www.zoomgov.com',
});
```